# Review notes on a team runbook for Claude Code Remote Control

A teammate drafted these runbook lines about Remote Control, which connects a phone or browser to a Claude Code session running locally.

```text
1. "Trusted devices now required": the local session is lost, start over.
2. Fix: reload the old session link on your phone.
3. Environment variables don't matter here.
4. Use Remote Control to get Discord messages into a session.
5. Claude can't message sessions on other machines.
```

**Line 1 is wrong.** The full message is `Trusted devices now required — run /remote-control to start a new session`. It means that the Remote Control session was started without the Trusted Devices requirement and that the requirement now applies to the user. The local session continues to run, minus Remote Control.

**Line 2 points to the wrong URL.** The user runs `/remote-control` at the Claude Code prompt in the terminal, then opens the new session on the phone or in the browser. That session's URL differs from the old link. Add a warning that earlier messages from the conversation might not be shown there.

**Line 3 needs an exception.** Remote Control has a requirement about `DISABLE_TELEMETRY` and `DO_NOT_TRACK`. Anyone who has set either variable should check it before starting the new session.

**Line 4 names the wrong feature.** Channels is the Claude Code feature that forwards Discord, Telegram, or iMessage into a session so that Claude reacts while the user is away.

**Line 5 should be replaced.** With cross-session messaging, Claude can message the user's sessions on other machines, as well as the user's cloud sessions.